**Leaving a tool call to normal permissions**

Sometimes a hook that runs before a tool call has no opinion about it and should leave the outcome to the usual permission rules. In the Claude Agent SDK, a `PreToolUse` callback expresses this by returning an empty object, written `{}` in both Python and TypeScript. No decision is recorded by the hook, and normal permissions apply.

```typescript
const protectEnvFiles: HookCallback = async (input, toolUseID, { signal }) => {
  return {};
};
```